After an airline catering company began encrypting with a key it manages itself, its Slack-assistant change digest turned thin: rows have identifiers, but the columns for hosts, methods and edited fields are blank.

This is expected in the Claude Tag Activity Feed. When an organization uses a customer-managed encryption key, or couldn't be checked for one, credential events and rule events keep their IDs while fields such as `updated_fields`, `hosts`, and `methods` are empty, whatever the change was. A rule is a domain entry or the hosts and paths that get a credential. Bundle events lose detail too: `plugin_ids_incomplete` is `true`, and `plugin_ids_added` and `plugin_ids_removed` can both be empty.

The digest should label blanks as "details omitted" and use the IDs to read the current credential, domain entry or plugin list through the Claude Tag API (beta, Claude Enterprise only).